**Confirming that a Zoom chatbot's server gets webhooks**

Typing a bot's slash command in Zoom Team Chat, for example `/yourbot test`, should produce a webhook in the server logs. If nothing arrives, five things need checking. The server must be started with `node server.js`, and ngrok must be up via `ngrok http 4000`. In Zoom Marketplace, the Bot Endpoint URL has to equal the ngrok URL, and the slash command has to be configured. Finally, the bot must be installed in the developer's account. The Zoom plugin's Team Chat troubleshooting guide, in Anthropic's knowledge-work-plugins repository, gives this list under "No Webhooks Received".